An empty folder is where the setup file for Enterprise Frontier Safeguards (beta) customer-owned storage on Amazon S3 should be saved, in both its CloudFormation and its Terraform version. With Terraform there is a concrete reason: it loads every `.tf` file that it finds in the folder. Before deploying or applying the file from the Claude Console's **Connect storage** dialog, also run this command and check that it shows the AWS account meant for your bucket:

```bash
aws sts get-caller-identity
```